The Claude Agent SDK for Python is spelled two ways depending on where the name appears. Python code imports from `claude_agent_sdk`, written with underscores. Pip, the Python package installer, knows it as `claude-agent-sdk`, written with hyphens. The README of Anthropic's Agent SDK Development Plugin (agent-sdk-dev) uses both forms in its troubleshooting entry on import errors, where the hyphenated one appears in the command that checks the installation:

```bash
pip show claude-agent-sdk
```